# Lab notes: apply day for a Google Cloud bucket

These notes follow one engineer building a bucket for customer-owned storage under Enterprise Frontier Safeguards (beta). The bucket had already been registered through the Admin API.

**09:00, download.** Registering by API doesn't remove the need for the Claude Console. On the Data retention page, in the Anthropic organization that registered the bucket, I selected **Organization**, then **Finish setup** beside the bucket, then **Terraform**. After entering the project ID, I saved `customer-bucket-setup-gcs.tf` to an empty folder.

**09:10, commands.** From that folder:

```bash
gcloud auth login
gcloud auth application-default login
gcloud services enable storage.googleapis.com --project acme-claude-storage
gcloud services enable cloudkms.googleapis.com --project acme-claude-storage
gcloud services enable iam.googleapis.com --project acme-claude-storage

terraform init
terraform apply \
  -var "project_id=acme-claude-storage" \
  -var "project_number=123456789012" \
  -var "organization_id=8a3f2c1e-5b7d-4e9a-a1c6-2f4e8d0b7c35" \
  -var "bucket_name=acme-claude-retention" \
  -var "region=us-east5"
```

The two `terraform` commands came from the Console dialog with our values filled in.

**09:15, the prompt.** On a first apply, `yes` is correct at `Enter a value:` only when the plan reads `Plan: 42 to add, 0 to change, 0 to destroy.` Ours did. Any other plan calls for `no`, a fresh download over the old file, and both `terraform` commands again. A plan that still differs goes to the Anthropic account team.

**After the apply.** The grants need 10 minutes to take effect. I used the wait to save the whole folder and the apply command, since the Console stops showing that command once the bucket is activated or the test passes. The next step is activation through the Admin API. The Console route is to click **Test setup** and wait for **Ready**.